Patrons of a county library system keep asking the chat agent whether a reserved book has arrived at their branch. The developer's stopgap is to paste a nightly export of holds into the agent's instructions, and it goes stale by lunchtime.

The agent runs on Claude Managed Agents (beta), where a custom tool is the better fit. A custom tool is one that the library's own code executes. When the agent needs a hold's status, it emits an `agent.custom_tool_use` event and then waits. It continues once a matching `user.custom_tool_result` event arrives with the answer.

Some program has to receive the call and post that result. If the library uses a self-hosted sandbox, its worker, the process that serves the agent's tool calls there, can be that program and query the catalog directly on each request.